The QuickBooks report traps file in Anthropic's Small Business plugin reports a measurement of two aging calls made on the same ledger on the same day. With `top_n = 10`, `summary.totalReceivables` was USD 25,907.38 across 10 customers and the 91+ bucket showed USD 0. With no `top_n`, it was USD 37,054.65 across 20 customers and the 91+ bucket held USD 467.00. The top-10 call understated receivables by 30%, and the one genuinely bad debt on the book disappeared silently.